Students on a coding-bootcamp platform submit small programs that call Claude, and the grader runs them in a sandbox with limited networking. One assignment asks them to resend a refused request to another model. On their laptops the solution passes. In the grader it fails with a 400 `invalid_request_error`:

```text
fallback_credit_token: cannot be redeemed from a sandbox with restricted network access; retry without it
```

The assignment uses fallback credit, a Claude Platform beta enabled by `fallback-credit-2026-07-01`. A refusal can carry a credit token, and a retry on another model sends it to avoid paying to cache the conversation twice. When code in a sandbox with limited networking sends that retry, the token is rejected.

The instructors should have solutions catch this message and resend the request without the token, since that is the remedy for this error.